Before a platform team adopts a new add-on, their lead, Tomasz, likes to know exactly what comes in the box. He is weighing the Better Stack plugin for Claude and wants an inventory for the team's notes.

The plugin's listing in the Claude marketplace names six included skills. Three deal with charts: chart-alerts, chart-generation and chart-styling. One, collector-queries, supplies metrics queries for Better Stack Collector sources. Another, connect-betterstack, connects the Better Stack MCP server and checks that it works. The last, dashboard-builder, guides the building of Better Stack dashboards. Tomasz can copy those six names into his notes as written, since they are the identifiers the listing uses under "What's included".